**Q: We just set up our Claude for Government tenant. I assumed new staff would land in some default organization until we sorted them out. Is that how it works?**

No. Claude for Government has no default organization and no fallback. Placement depends on routing rules, each of which says, in effect, "if a person matches this condition, place them in this organization." A new person who matches none of the rules is refused.

That means an empty rule list blocks every newcomer: until a tenant administrator adds at least one rule, no new person can sign in, and the Identity and access page shows a banner saying that no routing rules are configured.